**We run Claude through AWS. Can I restrict who reaches a particular workspace and the custom Skills inside it?**

On Claude Platform on AWS you can, and the control lives in AWS IAM. The cloud provider's IAM decides who has access to workspaces on that platform, and an IAM policy is able to name an individual workspace in order to grant access to it or deny it. This is relevant to custom Agent Skills, the bundles of instructions and scripts you upload, because the workspace is their isolation boundary. For a design with one workspace per tenant, review how access works on the cloud platform before depending on workspaces to separate those tenants.